**Telling who invoked a tool call in the Claude beta Messages API**

A tool call in the Claude beta Messages API can come from one of two parties: the model can make it directly, or a server tool can make it on the model's behalf. Tool use blocks such as `BetaComputerCursorPositionToolUseBlock` can record which one it was. They do so in an optional field named `caller`, whose type is `BetaToolUseCaller`.

```
BetaComputerCursorPositionToolUseBlock
  name: "cursor_position"
  toolset_name: "computer"
  caller: optional BetaToolUseCaller
```